Version 1.0.0 of the Anthropic TypeScript SDK (`@anthropic-ai/sdk`) is the first release whose requests use Claude API version `2026-10-21`. Releases before 1.0.0 do not use it. The link comes from the SDK's rule that each major version uses the API version that was current when the major version was released, so crossing a major version boundary is how an application changes API version.